**What Claude apps gateway does for developers**

Claude apps gateway runs on your network as a private HTTPS endpoint. Developers sign in to it through your identity provider (IdP), the corporate system that authenticates users. In the AWS example deployment, a developer's Claude Code session sends its model requests to the gateway, which forwards them to Claude models on Amazon Bedrock using the gateway's own IAM role. Because that role does the authenticating to Bedrock, model credentials never land on developer machines.